**Q: Managing partner won't read a long memo. Can Claude shorten the discovery analysis it wrote?**

It can. Claude condenses and reformats a discovery analysis into other formats, such as a one-page executive summary or memo for leadership. Name the reader, the points to cover and how quickly it has to be absorbed:

```
Condense this analysis into a one-page memo for our managing partner.
Focus on: the three biggest problems with their case, our strongest
evidence, and recommended next steps. Make it scannable—they need to
grasp the situation in 90 seconds.
```

Send this as a follow-up in the conversation where Claude produced the full analysis. Any dates, document numbers or quotes that later move into briefs or client communications need verification first.